**A comment mentions Claude and nothing happens**

Silence after an `@claude` comment on a GitHub issue or pull request can come from the commenter or from the repository's setup. On the commenter's side, confirm that the account has write access, keeping in mind that the rules on who can trigger runs include some exceptions. On the setup side, look for a missing GitHub App installation, disabled workflows, or an API key or OAuth token that was never added to repository secrets. These are troubleshooting checks for the Claude Code GitHub Action.